Kenji, a graduate student archiving online seminars, is receiving video frames in his Linux bot but doesn't know how many bytes to save from each one, or in what order.

The recording-bot pattern in the Zoom plugin's Meeting SDK Linux scenarios guide (a partner-built plugin in anthropics/knowledge-work-plugins) treats each frame as YUV420, delivered as a `YUVRawDataI420` object. The format has three planes, Y, U and V, and they are written contiguously, one after another. The Y plane takes `width * height` bytes. The U and V planes each take `(width/2) * (height/2)` bytes. Both dimensions come from the frame itself:

```cpp
void onRawDataFrameReceived(YUVRawDataI420* data) override {
    int width = data->GetStreamWidth();
    int height = data->GetStreamHeight();

    videoFile.write(data->GetYBuffer(), width * height);
    videoFile.write(data->GetUBuffer(), (width/2) * (height/2));
    videoFile.write(data->GetVBuffer(), (width/2) * (height/2));
}
```

Here `videoFile` is a `std::ofstream` held by Kenji's delegate class.